Long before a climbing-gym chain adopted Terraform, an admin had set Claude up by hand in the route-setters' Slack channel. A developer later brought the channel under Terraform and now wants to drop it again, expecting that Terraform only deletes what it created.

It doesn't work that way with Anthropic's Terraform provider. Destroying an `anthropic_beta_claude_tag_slack_channel` resource removes the channel from Claude Tag even if Terraform didn't set the channel up. Its settings, sessions, memory, and other Claude Tag data are deleted, and nothing brings them back.

To leave the route-setters' channel intact, the developer replaces the resource block with a `removed` block that sets `destroy = false` in `lifecycle`, then runs `terraform apply`. These resources call the Claude Tag API, which is in beta and open only to Claude Enterprise organizations.